**Argument order and export location for SDK helpers**

The resource ID comes first in the argument list of generated methods in the Anthropic SDK for TypeScript (`@anthropic-ai/sdk`), and the CLAUDE.md of anthropic-sdk-typescript holds helpers to that same order. As for where a helper class can be found, the answer is the resource that creates it, since the document says helper classes are re-exported from that resource.